Working across an entire customer book of business is something a user's AI workflows can do when they have unified, real-time context from Gainsight CS, by the account of one Claude marketplace listing. Those workflows, it states, can "identify and execute actions" over that whole set of customers. The listing making this statement is Gainsight (CS), which connects Claude directly to Gainsight CS.